Picture a contracts team that keeps rewriting the summaries Claude produces. Its path to a better-adapted model begins with spotting the errors in those summaries. Next the team curates a dataset from the problem cases, then retrains the model on it, and afterward keeps improving the result iteratively with fresh examples. Those four stages make up the workflow for fine-tuning Claude for legal summarization, a capability that Amazon Bedrock alone currently provides.